The "Finishing work" prompt, system prompt text that tells Claude Fable 5.2 to persist until requested work is done, was tested by replaying recorded sessions from an agentic coding product at `medium` effort. With a version of the text, Anthropic saw about half as many sessions end with unfinished work that could have been continued. Most endings that ask permission or offer to continue went away. Endings that list the remaining work and then stop were not removed. Output tokens rose by about 30 percent.